Regular and beta Messages calls take separate routes in the Anthropic Rust SDK (the SDK as a whole is also in beta). The differences line up like this:

| | Regular call | Call with a beta API feature |
| --- | --- | --- |
| Method | `client.messages().create(params)` | `client.beta().messages().create(params)` |
| User message | `MessageParam::user("Hello, Claude")` | `BetaMessageParam::user("Hello, Claude")` |

So a feature that the Claude API offers as a beta calls for the types found in `anthropic::types::beta`, a beta name given with `add_beta()`, and a call chain that starts with `client.beta()`.